Finding plugins worth cleaning up got easier in Claude Code 2.1.187, released June 23, 2026: those not used recently started being surfaced by the `/plugin` command. Revisiting earlier answers got a shortcut in that release as well. Pressing the ← and → arrow keys moves through them, and the command that gained this navigation was `/btw`.